**Which Claude models put their notes between tool calls inside `thinking` blocks?**

*My agent's "checking the config file next" remarks used to arrive as text. On a newer model they've vanished from the text blocks. Where did they go?*

Those remarks are progress updates, the short notes Claude writes before a tool call. On the Claude API, where the feature is in beta, nine models deliver them as `thinking` blocks: `claude-fable-5-2`, `claude-mythos-5-2`, `claude-fable-5-1`, `claude-mythos-5-1`, `claude-fable-5`, `claude-opus-5-6`, `claude-opus-5-5`, `claude-sonnet-5-6` and `claude-sonnet-5-5`. Any other model writes such notes as ordinary `text` blocks. If you moved to one of the nine, look in the `thinking` blocks. Their default `display` value, `"omitted"`, leaves the update blocks empty until you choose a setting that returns text.